An events company's engineer, Sunil, has connected an agent to a ticketing server with many tools. All of them are fine except one that cancels events, which he wants turned off without touching the rest.

The beta Claude Managed Agents API handles this with `BetaManagedAgentsMCPToolConfigParams`, the configuration override for a specific MCP tool (a tool from an MCP server). The required `name` identifies the tool to configure and must be 1-128 characters. Two optional, nullable fields follow: `enabled` says whether this tool is enabled, and `permission_policy` sets the permission policy for this tool. Each overrides the `default_config` setting.

```json
{
  "name": "cancel_event",
  "enabled": false
}
```

Since the override targets one named tool, Sunil disables the cancellation tool and leaves the server-wide defaults as they are.